Tomás builds booking sites for small yoga studios and hosts every one of them on Railway. He already talks through his code with Claude, and he wondered whether the same conversation could also handle the hosting side: getting an app live, keeping it running, and finding out why it broke.

The Railway connector in the Claude marketplace covers that ground. Once added, it lets Claude work directly with a user's Railway workspaces. Its listing sums up the purpose in one line: "Deploy, manage, and debug your apps and infrastructure on Railway." Those three verbs match Tomás's three needs. To set it up, he opens the Railway listing in the Claude marketplace and selects "Add to Claude." From then on, Claude can work with the projects and workspaces that his own Railway account can access.